**One stall, three behaviors across versions**

Yusuf supports engineers whose machines carry different Claude Code versions. All of them share a faulty AWS profile, yet one reports an endless wait and two report errors with different wording.

The AWS default credential provider chain, the local lookup for AWS credentials, is stalling in each case, and the version decides what appears:

* Before v2.1.207, a stalled chain left the request waiting indefinitely instead of failing.
* From v2.1.207 until v2.1.267, the request failed with `API Error: AWS default-chain credential resolve timed out`.
* From v2.1.267, the message reads `API Error: Could not load AWS credentials · AWS default-chain credential resolve timed out. Check or refresh your AWS credentials and try again.`

Yusuf can match both wordings on `AWS default-chain credential resolve timed out`. To test the profile, he runs `aws sts get-caller-identity` with the same `AWS_PROFILE` and fixes the profile if it hangs.